Reading the logs of a code-cleanup service for an astronomy club's Python scripts, a developer spots a request for line 0 and assumes it is invalid, since files have no line zero. Their validator rejects it, and no module ever gets its opening description.

The request is correct. In Claude's text editor tool (`str_replace_based_edit_tool`), the `insert` command places `insert_text` after the line named in `insert_line`, and `0` stands for the beginning of the file. That is the spot for a module docstring, the triple-quoted description at the top of a Python file. The input looks like this, with the docstring shortened:

```json
{
  "command": "insert",
  "path": "primes.py",
  "insert_line": 0,
  "insert_text": "\"\"\"Module for working with prime numbers.\n...\"\"\"\n"
}
```

The validator should accept `0`, and the application should write the text ahead of the file's first line.